Priya runs a small build service and has written an MCP (Model Context Protocol) server that knows when a deployment finishes. She keeps switching windows to check on it, then pastes the result into Claude Code by hand. She would like the server to speak up on its own.

Claude Code 2.1.80 (March 19, 2026) added a flag for this: `--channels`, released as a research preview. It allowed MCP servers to push messages into a Claude Code session, so a notice from Priya's server could arrive without her copying it over.

Two later releases adjusted the feature. Version 2.1.81 (March 20, 2026) added a permission relay, through which channel servers that declare the permission capability can forward tool approval prompts to a phone. Version 2.1.83 (March 25, 2026) disabled `AskUserQuestion` and the plan-mode tools while `--channels` is active.